# How to ask MCP clients to send an API key header to your remote server

The MCP Registry lists Model Context Protocol servers, each described by a `server.json` file. A remote server is one that clients reach at a URL, and it is declared in the `remotes` array. The Registry is currently in preview, so breaking changes or data resets may occur before general availability.

If your remote server expects an HTTP header such as an API key, the listing can tell MCP clients to send it.

1. Find the entry in `remotes` that describes the endpoint. It has a `type`, which names the transport, and a `url`, which must be publicly accessible.
2. Add a `headers` property inside that entry, as a sibling of `type` and `url`. It does not go at the top level beside `name` and `version`.
3. Describe the header that clients should send.

The finished file for an analytics service that authenticates with `X-API-Key` looks like this:

```json
{
  "$schema": "https://static.modelcontextprotocol.io/schemas/2025-12-11/server.schema.json",
  "name": "com.example/acme-analytics",
  "title": "ACME Analytics",
  "description": "Real-time business intelligence and reporting platform",
  "version": "2.0.0",
  "remotes": [
    {
      "type": "streamable-http",
      "url": "https://analytics.example.com/mcp",
      "headers": [
        {
          "name": "X-API-Key",
          "description": "API key for authentication",
          "isRequired": true,
          "isSecret": true
        }
      ]
    }
  ]
}
```

Two flags are set on the header. `"isRequired": true` marks `X-API-Key` as required, and `"isSecret": true` marks it as a secret. This is the Registry's own example of an authentication header, and it turns both on. No key value appears in the file, which holds only the header's name, its description and the two flags.